A site reliability engineer has a script that sets a region variable when Claude Code enters her `infra` folder. It works for a few commands, then the variable vanishes as soon as Claude moves into a subfolder.

The script is a `CwdChanged` hook, which Claude Code runs when a shell command in the main conversation changes the working directory. These hooks have access to `CLAUDE_ENV_FILE`, a file they can write variables to. What a hook writes there persists into subsequent Bash commands, but only until the next `CwdChanged` event, when Claude Code clears it.

The move into the subfolder was such an event, and her script wrote nothing that time. Since `CwdChanged` fires on every directory change, the fix is to check `new_cwd` in the input on each run and write the variable again wherever it is still needed.